**We're moving a Claude-calling job in GitHub Actions behind a deployment environment called `production`. Will its token still have the branch-style subject that our Anthropic rule expects?**

Expect a different subject. The `sub` claim in GitHub's identity token encodes the repository and the trigger context, and its trailing segment depends on the event:

- A push to a branch gives `repo:<owner>/<repo>:ref:refs/heads/<branch>`.
- A pull-request run gives `repo:<owner>/<repo>:pull_request`.
- An environment-gated deployment gives `repo:<owner>/<repo>:environment:<name>`.

Your gated job therefore presents something like `repo:your-org/your-repo:environment:production`. With Workload Identity Federation, an Anthropic federation rule matches on this claim, along with others such as `repository_owner` and `ref`, to determine which runs can authenticate to the Claude API. Review the rule's `subject_prefix` against the environment form before you make the change.